After reaching his Fable limit in the browser, a product manager on Claude Max tried a workaround: he opened the phone app and then his terminal, hoping different rules applied there. They don't. The usage limit and usage credit rules for Claude Fable 5.2, Fable 5.1, and Fable 5 work identically in Claude on the web, Claude Mobile, Claude Desktop, Claude Cowork, and Claude Code.

On Max, Ultra, and premium seats on Team or seat-based Enterprise plans, once Fable use reaches 50% of the weekly limits, he can continue with usage credits, which pay for usage beyond the plan, or switch to another Claude model. On Pro and on standard Team or seat-based Enterprise seats, Fable runs on usage credits from the start in all five products.